Lena copied `https://api.example.com:8443/v2` from a vendor's setup guide and meant to list it as the one place where her fleet-maintenance agent may use the vendor's key. She also has a long list of regional subdomains to cover.

The field she is filling in is `allowed_hosts`, part of a `"limited"` `networking` setting on an `environment_variable` vault credential. It names the destination hosts of outbound requests that the secret is substituted into, and she sets it through the Claude API's beta endpoint `POST /v1/vaults/{vault_id}/credentials`. Each entry is a bare hostname, an IPv4 address or a `*.` wildcard. URLs, ports, paths and IPv6 addresses aren't accepted, so her copied string has to shrink to `api.example.com`.

```json
"networking": {
  "type": "limited",
  "allowed_hosts": ["api.example.com", "192.0.2.1", "*.example.com"]
}
```

The list holds up to 16 entries, and a wildcard entry saves Lena from spending one on every subdomain.